**What the MSCI Connector gives access to**

The MSCI Connector for Claude provides, in MSCI's own words, "Entitlement-based access to our proprietary data and analytics spanning index, portfolio risk, sustainability, climate and private assets research." That description appears on MSCI's listing in the Claude marketplace. It names five research areas and attaches one condition to them, which is that access is based on entitlement.